**Q: Can I test our plugin marketplace for Claude Desktop on 3P without actually installing its plugins on my machine?**

Yes, if you have Claude Desktop 20.3155.0 or later. Open the in-app configuration window, go to **Plugins**, and click **Validate** in the marketplace's entry. Claude Desktop fetches the marketplace, which is your `marketplace.json` catalog of plugins, and installs nothing. It then tells you three things:

- why the marketplace can't load, if it can't
- which of its plugins Claude Desktop would leave out
- which plugin levels have no effect

Plugin levels are the per-plugin settings, such as `"required"` or `"not_available"`, in an entry whose `installationPreference` is `"by_plugin"`. A level has no effect when the plugin's name is misspelled, and **Validate** finds such names.